**A request failed while my tests were still going. Where do the "stopped" results belong in the saved conversation?**

They go into the last results message. When the loop in Anthropic's async tool loop tutorial (Python, Claude Messages API) stops before it stores a response, nothing from Claude follows the last tool results. That happens after an error, and after a response that stopped early, such as one with `stop_reason` `max_tokens`, which is never stored.

The shutdown code then gives each running call a result with `"status": "failed"` and passes those to the results helper, `add_results`. The helper merges them into that last `user` message, where a failed result replaces the same call's running result. No request is sent at this point. These results matter once you save `messages` and send the conversation again later.